**Customizing /call-prep or saving your own skill**

/call-prep, like any plugin skill in Claude Cowork, is a starting point. Users can customize it with their own practices and expertise, or save what they have done as a skill of their own. One prompt covers both options:

```
Make what we've done in this task so far into a skill, or edit the /call-prep skill with my feedback.
```

After a few minutes of conversation, the skill runs with the user's standards from then on.